**My NOT NULL constraints are rejecting local session rows**

*Loading Compliance API session objects into a table. Which user and workspace columns must allow nulls?*

For local sessions, the Claude Enterprise sessions that run on users' machines, plan the columns like this:

- `user.id` is always set, even after the account is deleted. Keep it required and use it to identify the user.
- `user.email_address` turns `null` when the account has been deleted, or when the user no longer belongs to an organization your key can read.
- `workspace_id` is `null` when the session was not associated with a workspace.

An excerpt of a valid object:

```json
{
  "workspace_id": null,
  "user": {
    "id": "user_01HqRsTuVwXyZaBcDeFgHiJk",
    "email_address": null
  }
}
```